**Q: When I log "filing" in the regulatory-legal `comments` skill, the filing reminder gets set for the regulator's actual deadline day, correct?**

No, it lands earlier. When a decision is logged as "filing", the `comments` skill in the regulatory-legal plugin of Anthropic's claude-for-legal repository prompts you for a filing deadline reminder set at the comment deadline minus 5 business days. Those five days are there for internal review of the comment, and they are counted in business days, not calendar days.

The prompt is tied to the "filing" decision, which you log with a command of the form `/regulatory-legal:comments --decide CMT-001`, where `CMT-001` is the tracked proposed rule's ID.